A game studio's test agent opens the level editor, looks at the screen and clicks through menus to catch broken buttons. After a switch to Claude Fable 5.2 it still works in the studio's Amazon Bedrock environment, yet the same requests sent to the Claude API fail with a 400.

The cause is the version of the computer use tool, which lets the model operate a desktop. The agent declares the earlier `computer_20251124` tool. On Claude Fable 5.2 that tool returns a 400 on every platform except Amazon Bedrock, which explains why only one environment broke.

The fix is to replace `computer_20251124` with `computer_toolset_20260801` in requests to `claude-fable-5-2`. A passing test on Bedrock shows nothing about the old tool elsewhere, so the studio should run its checks on each platform it deploys to.